Measuring a prompt's size in tokens before sending it to the Claude API takes one conversion in Rust. Build the message request as usual with the beta `anthropic` SDK, turn those params into counting params, and give the result to the `count_tokens` method on `client.messages()`. The conversion is `MessageCountTokensParams::from(&params)`.

```rust
let count_params = MessageCountTokensParams::from(&params);
let count = client.messages().count_tokens(count_params).await?;
```